**A credential refused because of its network scope**

Imagine creating an environment variable credential for `api.github.com` on a self-hosted Claude Managed Agents server and getting back a `400` error. The error names the field that broke one of the server's own rules. When network scope is the cause, two things need checking. Either the type of `networking` (`Networking` for C# and Go) isn't `limited`, or a host in `allowed_hosts` (`allowedHosts` for Java and PHP, `AllowedHosts` for C# and Go) is absent from the server's `egress.allowed_hostnames` list.